**Q: What's the full sequence for editing an existing .pptx at the XML level with Anthropic's pptx skill?**

The pptx skill in anthropics/skills unpacks the deck, changes its structure, edits content, repacks and validates:

```bash
python3 -c "import sys,zipfile; zipfile.ZipFile(sys.argv[1]).extractall('unpacked')" deck.pptx
python scripts/add_slide.py unpacked/ slide2.xml --after slide2.xml
python scripts/clean.py unpacked/
(cd unpacked && rm -f ../out.pptx && zip -XrDy ../out.pptx .)
python scripts/office/validate.py out.pptx --original deck.pptx
```

`add_slide.py` duplicates a slide. To reorder or delete slides, edit `<p:sldIdLst>` in `ppt/presentation.xml`, then run `clean.py` to remove orphaned slides, media and rels. Edit slide content in `ppt/slides/slideN.xml` after that, before zipping. Two details of the zip command matter: run it from inside the directory, and remove the old output file first, or deleted parts survive in the archive.